**Always ask**, the user setting that makes Claude request approval before each Web Search or Web Fetch call, behaves differently for scheduled tasks in Claude Desktop on third-party (3P). When a scheduled task in the Claude tab runs on its schedule in **Auto**, Claude Desktop declines the call to that tool, and the run carries on without the step. This rule covers tools that the user set to **Always ask**, as opposed to ones that the administrator's configuration set to ask.